**Resuming workflow runs after `budget_reached`**

`budget_reached` leaves the open workflow runs (executions of agent-written programs) of a Claude Managed Agents session (beta) paused. Either raising the budget or removing it resumes the runs that the budget paused, with two exceptions. Runs that an interrupt also paused don't resume this way. When the session's usage includes a model with no list price, raising isn't enough, and only removal works. The pause doesn't stop the clock on a run's lifetime, so a run may end with `timeout_error` before anyone changes the budget.